**Q: Where do I register Anthropic as an OAuth client and generate its secret? I'm setting up grants for Claude Managed Agents.**

There is no secret to generate. With workload authorization grants (beta, by request), Anthropic sends the signed JWT without a client ID or client secret. Your authorization server must accept JWT bearer token requests (RFC 7523) with no client authentication, and it must let you inspect the JWT's header and claims, since those are what you verify.

In your authorization server metadata, add:

- `grant_types_supported`: `urn:ietf:params:oauth:grant-type:jwt-bearer`
- `authorization_grant_profiles_supported`: `urn:ietf:params:oauth:grant-profile:wag`

The second entry is optional and advertises that you support workload authorization grants.